`sealed` and `internal` are the defaults in the Anthropic C# SDK's style notes (CLAUDE.md): a type is `sealed` unless designed for inheritance and `internal` unless deliberately public. The `Anthropic`, `Anthropic.Bedrock` and `Anthropic.Mcp` projects grant the test project `InternalsVisibleTo`, and another project can add it if needed. On compatibility, changing an existing public signature counts as a breaking change even where `detect-breaking-changes` can't see it, whereas adding an overload usually does not.